**The simplest way to cache a large document on the Claude API**

An application that sends one large document, say 50KB, with request after request can have the Claude API pick what to cache: the last cacheable block. In Python this takes one extra argument, placed at the top level of the call next to `model` and `system`. The feature is automatic prompt caching, and the argument is `cache_control`:

```python
client.messages.create(
    model="claude-opus-5-6",
    max_tokens=16000,
    system=large_document_text,
    messages=[{"role": "user", "content": "List the open questions"}],
    cache_control={"type": "ephemeral"},
)
```